**Q: Does the official MCP Registry have any kind of uptime target?**

Yes. The charter of the MCP Registry Working Group, which operates the hosted registry at `registry.modelcontextprotocol.io`, lists uptime of at least 99.9% as one of its success criteria. The target comes paired with automated monitoring and alerting, so the criterion covers how the service is watched as well as how often it is available. The registry is the open catalog and API of publicly available Model Context Protocol (MCP) servers. Read the 99.9% figure as a goal that the working group measures itself against: the charter lists the related work item, uptime and monitoring automation, with the status Planned and a target date of Q2 2026.